**Decision Guide: Does the Paddle Plugin Cover Your Task?**

Paddle's plugin listing on the Claude marketplace describes what an AI agent can do once it connects to the Paddle MCP server, a Model Context Protocol server that supplies the agent with tools. Use the questions below to match a task against the listing's claims.

**Are you setting or changing prices?** The listing says a connected agent can build and evolve your pricing model. Regional pricing and migrations are both named as part of that work.

**Are you bringing on an enterprise customer?** Enterprise onboarding is listed as its own capability, and it covers custom pricing and manual invoicing.

**Has a payment failed, or is a bill in question?** Investigating failed payments and resolving billing issues are both among the stated capabilities.

**Does a customer want a different subscription state?** According to the listing, the agent can process upgrades and downgrades as well as pauses and cancellations.

**Are you a developer working on an integration?** Three development tasks appear: generating integration code, configuring webhooks (notifications that one system sends to another when an event occurs) and simulating events for testing.

A single job may touch several of these questions. A pricing migration accompanied by new integration code, for example, draws on the first answer and the last, while an enterprise customer who later asks to upgrade draws on the second and the fourth.